The Claude pilot at Gwen's disaster relief organization went well, but use has not spread beyond the first few people. Gwen, who administers the account, wants a routine that widens adoption.

She has reached Acceleration, the third phase in the Claude for nonprofits admin guide, which covers scaling and integration. The guide recommends building a schedule of weekly use case spotlights and tracking activity metrics through both the usage analytics dashboard and surveys. It also recommends enabling appropriate connectors and capabilities in admin settings, and sharing success stories internally on a regular basis.

Gwen assigns one use case to each week and can draw on the use case library for ideas. She looks through the MCP connector directory, turns on suitable connectors in admin settings, and circulates colleagues' wins. Usage analytics are viewable on Team and Enterprise plans.